**Our backend is Go. Is the async tools example for the Claude API Python-only?**

It isn't. The docs tutorial "Build an async tool loop" has a Messages API program in eight languages: Python, TypeScript, C#, Go, Java, PHP, Ruby and Rust. Add `?sdk_languages=go` to the tutorial's URL for yours. The other values are `typescript`, `csharp`, `java`, `php`, `ruby` and `rust`.

Each program is shown in five parts, which go into one file in order.

Expect the same gaps as in Anthropic's reference Python loop. The programs leave out progress updates, later user messages, failed requests beyond the SDK's retries, settings such as `thinking` and `fallbacks`, and the cases for server tools, the MCP connector and programmatic tool calling.